A support-tools developer finds that one tool returns pages of boilerplate around a few useful lines. She wants Claude to receive a trimmed version, and for other tools she wants to attach a short remark to the result.

A `PostToolUse` hook in the Claude Agent SDK, a callback that runs after a tool call succeeds, handles both through `hookSpecificOutput`. `additionalContext` appends information to the tool result, as in this Python callback:

```python
async def add_note(input_data, tool_use_id, context):
    return {
        "hookSpecificOutput": {
            "hookEventName": input_data["hook_event_name"],
            "additionalContext": "Times in this result are UTC.",
        }
    }
```

For the trimming, she sets `updatedToolOutput`, which replaces the tool's output before Claude sees it. It works for built-in and MCP tools in both the Python and TypeScript SDKs. The older `updatedMCPToolOutput` field replaces MCP tool output only, so it would not cover a built-in tool.